**Instructions that contradict each other**

Five people have edited Nadia's project configuration over two years. One file tells Claude Code to use the old build tool, a skill mentions the new one, and nobody remembers which rules are current. Her installation is fine; the written guidance is the problem.

The `prompt-audit` subcommand of `/doctor` audits instructions rather than setup. At the Claude Code prompt, Nadia types:

```
/doctor prompt-audit
```

Claude then checks her `CLAUDE.md` files, skills and other configuration for outdated or conflicting instructions. It does this instead of the regular setup checkup, so she would run plain `/doctor` separately for installation, extension or permission issues. The `prompt-audit` subcommand requires Claude Code v2.1.283 or later.